**Planning memo: bounding what enters context in a travel-booking assistant**

The assistant runs on the Claude API, and its context grows from three sources whose size we do not control in advance: what travelers paste in, what our tools return, and what the web serves. This memo proposes a limit for each, with the aim of lowering cost per completed task.

**Traveler input.** People paste itineraries and long email threads of any length. We will put the Claude API's token-counting endpoint in front of the model as an ingestion gate. The order is to count tokens first and decide second. An oversize payload is truncated, summarized, or routed to the Files API.

**Our own tools.** The current booking tool dumps every record that it has. Narrow accessors are preferable to broad data-dump tools, in the way that `get_policy(claim_id)` is preferable to `get_all_policies()`. We will split ours accordingly:

```text
before:  get_all_bookings()
after:   get_booking(booking_id)
         list_bookings(limit, fields, date_range)
```

The list tool takes `limit`, `fields` and `date_range` so that a question about next month's trips returns only a few records and only the needed columns.

**Web pages.** Hotel and airline pages arrive with boilerplate. The web fetch tool's dynamic filtering keeps it out of the context and so reduces input tokens.

**Risks.** Narrower tools may lead the model to spend discovery turns fetching data that it used to read in one go, so we will compare cost and quality on our eval before keeping the change. Because the redesign edits `tools`, it should apply to new conversations. One already in flight would restart its cache and, on models that run the preserved-thinking check, would be left with invalid thinking blocks in its history.